**Q: I maintain an MCP server, and a Claude Code user tells me the API refused one of my tool's schemas. How do I find out what's wrong, and what should I change?**

Ask for the debug log line containing `the API refused this tool's input schema`. It names the tool, and it finishes with `The API said:` followed by the API's reason for the rejection. Use that reason to correct the tool's input schema on your server.

Also validate the arguments your server receives. Since v2.1.300, Claude Code handles a refusal by removing some or all of the schema and resending the request, so Claude can still call your tool, but its calls may not follow the schema you defined.